**Worked example: giving a key file to the Compose stack of self-hosted Claude Managed Agents**

An operator has a credential in a file named `gcp-key.json`, and the server needs it. Pasting the key into the YAML settings file is not an option. Credentials never go there; the server takes them from environment variables or from the identity that the cloud attaches to its host.

**Step 1: place and mount the file.** The operator copies `gcp-key.json` next to `docker-compose.yml` and adds this entry to the `x-server-mounts` list in `docker-compose.yml`:

```yaml
- ./gcp-key.json:/etc/cma-server/gcp-key.json:ro
```

What follows the first colon, `/etc/cma-server/gcp-key.json`, is where the file appears inside the container.

**Step 2: point the server at it.** That container path becomes the value of the setting that names the file, or the value of a variable in `.env`. The operator here uses a variable. A line in `.env` is not enough alone, because the server container gets only those variables named in the `environment:` list of the `cma-server` service. The operator adds the variable's name to that list and writes the container path as its value in `.env`.

**Step 3: apply.**

```bash
docker compose up -d
```

A restart would leave the change unapplied, since restarting does not read `.env` again.

**Step 4: record the edits.** Both changes were made in `docker-compose.yml`, and an upgrade replaces that file. The operator notes the mount line and the variable name, so that both are added to the new release's `docker-compose.yml` before its stack is started.